**Dreams permissions on Claude Models on Google Cloud (Anthropic managed)**

Dreams is a research preview feature, and access to it has to be requested. On Claude Models on Google Cloud (Anthropic managed), five IAM permissions control its routes:

```
dreams.create   POST /v1/dreams
dreams.get      GET /v1/dreams/{dream_id}
dreams.list     GET /v1/dreams
dreams.archive  POST /v1/dreams/{dream_id}/archive
dreams.cancel   POST /v1/dreams/{dream_id}/cancel
```

`roles/claude.admin` and `roles/claude.user` include all five. `roles/claude.viewer` includes `dreams.get` and `dreams.list` and none of the others.